**Q: Can an Owner turn `claude --cloud` on for us? We're on Claude Enterprise with the HIPAA configuration applied.**

No setting turns it on. The HIPAA configuration brings Claude Code and Cowork sessions on a member's own computer (local mode) under your Business Associate Agreement (BAA), and cloud sessions aren't available while it is applied. That includes:

- Claude Code cloud sessions, whether started from Claude Code on the web, Claude Desktop or `claude --cloud`
- Claude Code in the Claude mobile app
- Cowork in the cloud, started on the web or in the Claude mobile app
- Scheduled tasks that run in the cloud
- Self-hosted environments, which run cloud sessions on your own infrastructure

Hosting a cloud session yourself is therefore not a way around the restriction.